**Q: I build internal tooling and I'm curious what won Grafana over. How did Claude do on observability work, and why bother with more than one model?**

Anthropic's case study on Grafana Labs reported that Claude consistently showed superior performance on the nuanced requirements of observability data, ranging from understanding database queries to generating accurate visualizations. The main models behind Grafana Assistant at that point were Claude Sonnet 3.7 and Claude Haiku 3. According to the same case study, having a family of models was particularly valuable because Grafana could optimize for deep technical analysis in some cases and quick responses in others, depending on the specific use case.